**Worked example: reading two events for one Claude Tag domain entry**

An administrator at a Claude Enterprise organization adds a domain entry to a Claude Tag Bundle and edits it a week later. The Claude Tag API is in beta and is available only to Claude Enterprise organizations. The Compliance API is on, so the Activity Feed records both changes. In event names a domain entry is a proxy rule, and the two events share one `rule_id`.

| Field | `ccr_agent_proxy_rule_created` | `ccr_agent_proxy_rule_updated` |
| --- | --- | --- |
| `hosts` | `api.example.com` | `api.example.com` |
| `ports` | 443 | 443 |
| `methods` | `GET` | empty |
| `action` | `allow` | `require_approval` |

Each column is a picture of the entry after that change. The edit itself is found by setting the later event beside the previous event with the same `rule_id`.

Two differences come out of that comparison. First, `action` moved from `allow` to `require_approval`, so an allow entry became one that requires approval. The third possible value, `deny`, marks a block entry. Second, `methods` became empty, which means that the entry now matches all methods. An empty `ports` field works the same way for ports, and `ports_truncated` is `true` when a long list of ports was cut.

The reading of the empty field holds here because `hosts` is still filled in. If the organization uses a customer-managed encryption key, or couldn't be checked for one, the events keep their IDs but fields such as `hosts` and `methods` are empty whatever the change was.

One kind of edit stays hidden even in a complete pair of events. If the administrator also reworded a path pattern or path prefix, the comparison doesn't show it.